**How the manual MCP tunnel stack locks down its containers**

Running without root, without a writable root filesystem and without Linux capabilities is the baseline in the reference Docker Compose file for manually installed MCP tunnels, a Claude Platform research preview. The settings responsible are `user: "65532:65532"`, `read_only: true`, `cap_drop` set to `ALL`, and `no-new-privileges:true` under `security_opt`. Images are fixed by SHA-256 digest. Operational settings are `restart: unless-stopped`, `stop_grace_period: 30s`, and log rotation:

```yaml
logging:
  options:
    max-size: "10m"
    max-file: "3"
```

All of these apply to both the `cloudflared` service and the `mcp-proxy` service.